Stall profiles for a farmers' market directory are generated from vendor applications, and each detail links to the sentence supporting it. The publishing script crashed on a profile where `market_days` was empty, and another went live with a link pointing nowhere.

The script uses citations in the Claude API and prompts `claude-opus-5-6` for one "field: value" line per field, citing the document for each. That layout is only a prompt request, and the API guarantees neither a value nor a citation for every field. The last parsing step is therefore a check on both. In Python, where `record` is the app's own dictionary of parsed values and their citations:

```python
incomplete = [
    name for name in ("products", "market_days")
    if not record.get(name, {}).get("value")
    or not record.get(name, {}).get("citations")
]
```

The directory holds back any profile with a non-empty `incomplete` list for an organizer to review.